Where does a Legacy ZDR (legacy zero data retention) organization on Claude Platform accept the data retention terms when it brings its own encryption key? It does so at the same point where it switches the workspace to Standard data retention and attaches the key. With the key attached, that workspace's retention can no longer be turned off. All three actions belong to the attach step of customer-managed encryption key (CMEK) setup.